Mapping back to the original image is the last step in rescaling a point from the Claude API. It starts from relative coordinates, the values in [0, 1] that result from dividing Claude's pixel position by the width and height of the resized image Claude processed. Multiply the relative x by the original width and the relative y by the original height. For a 1075x1520 upload, the Python expression looks like this:

```python
rel_x, rel_y = 0.5, 0.5  # relative coordinates of Claude's point
print((rel_x * 1075, rel_y * 1520))  # (537.5, 760.0)
```